The tax-season-organizer skill in Anthropic's Small Business plugin includes a worked example of self-employment (SE) tax, built on an illustrative net profit of USD 80,000 and 2025 tax-year rates:

```
Net profit:      USD 80,000
SE tax base:     USD 80,000 × 92.35% = USD 73,880
SE tax:          USD 73,880 × 15.3%  = USD 11,304
Deductible half: USD 11,304 ÷ 2      = USD 5,652
```

The example moves from profit to the SE tax base, then to the tax itself, and ends with the half of the tax that is deductible.